Every Sunday evening, a volunteer at a community theater writes captions for rehearsal clips and then logs into each social network to post them. He would like the writing and the posting to happen in one conversation. The OpusClip plugin for Claude is described as doing both from chat. It can generate platform-ready social copy, which is the text that accompanies a post, and it can schedule or publish clips to the social accounts the user has connected. The volunteer could publish one clip right away and schedule others for the week before opening night, provided the theater's accounts are connected. OpusClip's marketplace listing says the plugin supports complete workflows, "from raw upload to a published short," so the steps begin with his unedited footage and end with the post.